**`Git clone timed out after 120s` in Claude Code**

`Git clone timed out after 120s` means that adding or updating a plugin marketplace, a catalog Claude Code installs plugins from, ran past its time limit. Claude Code allows 120 seconds by default for cloning a marketplace, and the same allowance covers re-cloning one to update it. The message is followed by a hint to set the environment variable `CLAUDE_CODE_PLUGIN_GIT_TIMEOUT_MS`, which raises the limit.